**One reminder, then stop**

An agent that must deliver its answer through a tool needs a rule for replies that call no tool at all. One workable rule allows a single nudge and gives up, recording nothing, if it happens again.

```python
if recorder or (nudged and not uses):
    break
if not uses:
    nudged = True
    reminder = {"type": "text", "text": desk_agent.NUDGE_MESSAGE}
    history.append({"role": "user", "content": [reminder]})
    continue
```

`uses` lists the `tool_use` blocks in the reply, and `recorder` is set once the terminal answer-recording tool has been called, which is the normal exit. This Python logic is part of `run_task()` in the Claude Cookbook's latency optimization guide for the Claude API.